**"Already managed under another Verification Portal profile" after Refresh. Support ticket mandatory?**

No, a ticket is one of two options. The full message in Anthropic's Verification Portal is “The Claude Platform organization on this account is already managed under another Verification Portal profile”, and it can appear when you click **Refresh** on a linked cloud account and the Claude Platform organization doesn't get linked.

The first option is to sign in as an admin of the Claude Platform organization that the message refers to. The second is to contact Anthropic support through https://support.claude.com/en/articles/9015913-how-to-get-support. Should you write to support, include your organization's name, the cloud account's ID, and the message exactly as it was shown.